In late 2026, a developer adds a chat sidebar to a transit-enthusiast site. Visitors ask about rail lines that opened that September, and the developer wants to know whether Claude Haiku 5.5 can be expected to know them unaided.

The date to check is the reliable knowledge cutoff, the date through which a model's knowledge is most extensive and reliable. For Claude Haiku 5.5 it is June 2026, and its training data cutoff is also June 2026. September openings fall after both dates, even though the model was released on October 7, 2026.

Switching to Claude Fable 5.2 would not move the date, since its reliable knowledge cutoff is June 2026 too. Claude Sonnet 5.6 and Claude Opus 5.6 reach October 2026. To stay on Claude Haiku 5.5, the developer can put the site's own recent articles in the prompt.